**Why deleting a Code Artifact can return 404**

An `artifact_id` that matches no Code Artifact and an `artifact_id` that names an Artifact owned by a different parent organization both lead to status 404. Either case can therefore be behind a 404 from the Claude Compliance API's Delete Code Artifact endpoint (`DELETE /v1/compliance/apps/code/artifacts/{artifact_id}`). If the server is unable to delete in every organization the key reaches, the caller sees 403 `deletion_not_allowed` where the 404 would have been.